**`CLAUDE_STREAM_IDLE_TIMEOUT_MS` and hung upstreams**

`CLAUDE_STREAM_IDLE_TIMEOUT_MS` extends how long Claude Code waits on a stream that carries only pings, and that longer wait also applies when something is stuck. If an upstream hangs while the Claude apps gateway keeps sending pings, plan for up to two streams of the full pings-only length before Claude Code gives up on streaming. With an upstream other than `provider: anthropic` and a value of `1800000`, each of those streams can last about 37.5 minutes.